Marisol leads a small engineering team that wants to add live captions, on-screen text detection and mood tracking to her company's Zoom meetings. Her first planning question is how many separate connections to the meeting the team has to build.

The AI Integration use-case guide in the partner-built Zoom plugin, found in Anthropic's knowledge-work-plugins repository, includes an example AI pipeline architecture with just one. A single RTMS (real-time media streams) WebSocket sits at the top of the design, and it branches into three streams: audio, video and transcript. All later processing draws on those three.

To set this up, the guide has developers configure an RTMS app in Marketplace with the Audio stream, Video stream and Transcript stream enabled. The app then handles the `meeting.rtms_started` webhook event, whose payload supplies the connection details `server_urls`, `stream_id` and `signature`.